Channel IDs and workspace IDs in the Claude Tag API can stop resolving. A `404` on one that you saved means the channel or workspace was removed or received a different ID. To recover the current value, locate the workspace in your list of workspaces, or find the channel through Slack's own IDs. There is one caution for this beta, which only Claude Enterprise organizations can use: when listing workspaces fails as well, the saved ID might be perfectly valid. Hold on to it and resolve the listing error before anything else.